**Beginner here. Is there a way to ask the Claude Python library itself what version it is while my code is running?**

There is. The Anthropic Python SDK, installed as the `anthropic` package, exposes its version in the `__version__` attribute, and printing it shows the release in use at runtime:

```python
import anthropic

print(anthropic.__version__)
```

Note the two underscores on each side of `version`. This check helps after an upgrade, because missing features usually mean your Python environment is still on an older release. The first number printed is the major version, which matters for another reason too: it determines the Claude API version that your requests use. Release 2.0.0, for instance, is the first on API version `2026-10-21`.